Hex is available in Claude as an interactive connector, meaning a tool that users open and interact with inside the conversation through MCP Apps. Anthropic included it in its January 26, 2026 announcement. A user asks data questions, and the answers come back complete with interactive charts, tables and citations.